**For a low-risk device study, Anthropic's clinical-trial-protocol skill says you can start with IRB approval alone, with no FDA submission first. Have I got that right?**

Yes, provided the device is Non-Significant Risk (NSR). The skill's Section 10.6 guidance, covering 21 CFR 812, puts NSR devices under an abbreviated investigational device exemption (IDE): the study begins after institutional review board (IRB) approval with an NSR determination, though FDA may audit. A Significant Risk (SR) device is an implant, a life-support device, or one of substantial diagnostic or therapeutic importance. It needs a full IDE, submitted to FDA for a 30-day review, followed by IRB approval before the study begins. The full IDE also brings investigational labeling, annual FDA reports and safety reports.